Either a product photo or a few facts is enough to start a complete Etsy listing, with its category, description, title and 13 tags. The listing is saved as a draft once it has been approved. This is the work of listing-from-photo, a skill in the Create Listing for Etsy plugin in the Claude marketplace.